# Multiple-Choice Quiz: Budgets and Interrupts in Claude Managed Agents

A budget caps the list cost that a Claude Managed Agents session may consume, and the session pauses at that cap. A multiagent session has a primary thread plus other threads.

**1. A thread reports `end_turn` on `session.thread_status_idle`. Can the session be paused at its budget?**
(a) No. (b) Yes. (c) Only if the thread was interrupted.

**2. A session is idle with `stop_reason: budget_reached`, and you send `user.message`. What happens?**
(a) It is queued. (b) It resumes the session. (c) It is rejected.

**3. A new budget value must exceed which figure for the paused work to continue?**
(a) The old cap. (b) The consumed list cost. (c) Neither.

**4. A running multiagent session receives `user.interrupt` without `session_thread_id`. Which threads stop?**
(a) The primary only. (b) All except the primary. (c) Every non-archived thread.

## Answers

1. **(b).** A thread whose final request both finishes its turn and crosses the cap reports `end_turn`. The session-level `stop_reason` still says `budget_reached`, which makes it the value to rely on.
2. **(c).** Events that start new work get a 400 at the cap, and the error names the settle events that are still accepted: `user.tool_confirmation`, `user.tool_result`, `user.custom_tool_result` and `user.interrupt`.
3. **(b).** The comparison is with what has been consumed, so the new value may be above or below the previous cap. Once the update is accepted, the work resumes on its own.
4. **(c).** The primary thread is included, but the interrupt is not limited to it. Passing `session_thread_id` narrows it to one thread.